**32000 Hz, 16-bit PCM**

A sample rate of 32000 Hz and a depth of 16 bits, delivered as raw PCM in either mono or stereo: these are the figures to expect when handling raw meeting audio from Zoom on Linux. They are the values that the Zoom plugin, a partner-built Claude plugin, records in its Linux reference as the audio format of the Zoom Meeting SDK.